**Workload Identity Federation isn't possible where one of our services runs. Are we stuck without a good way to authenticate to the Claude API for Managed Agents?**

No, there is a recommended fallback: an API key scoped to one workspace. For an application that calls the Claude API to run Claude Managed Agents (beta), the order of preference has two steps. Where you can, authenticate through Workload Identity Federation, with a federation rule that is enabled in one workspace only. Where you can't, use a key limited to a single workspace.

Your other services should still use federation if it works for them. If any of them goes through Claude Models on Google Cloud (Anthropic managed), learn how access through Google Cloud IAM works before you depend on workspaces to limit access.